Terraform may authenticate to the Claude API as someone other than the profile you configured, with nothing in the output to tell you. With the Anthropic Terraform provider, the usual suspect is an exported `ANTHROPIC_AUTH_TOKEN` or `ANTHROPIC_API_KEY`, which outranks a profile. Deleting the variable from the job or shell resolves it. Alternatively, name the profile in the provider block, as in `profile = "admin"`; that `profile` argument makes the block ignore every other credential in the environment.